`multiagent.multiagent_20261001.workflows.enabled` is a nested block in the Anthropic Terraform provider's `anthropic_beta_agent` data source, under the `workflows` setting that shows whether a Claude Managed Agents agent can start workflow runs. The block has two read-only attributes. `inline_agents` states whether a run's plan can define inline agents, which are not saved. `predefined_agents` lists the saved agents that a run's plan can use, each resolved to a specific version.